QuickDesign's MCP OAuth tokens are held in two forms, according to the privacy notes in the QuickDesign skill documentation. On the server side they are stored hashed-at-rest. The plaintext version, the documentation says, lives only in claude.ai's secure storage. These are the tokens issued when a user connects claude.ai to QuickDesign's MCP server as a custom connector.